`zoom-sdk-android-6.7.5.37500` is the local package that the Meeting SDK Android Guide was checked against. The guide belongs to the partner-built Zoom plugin for Claude in the GitHub repository anthropics/knowledge-work-plugins and deals with integrating the Zoom Meeting SDK on Android. According to the guide's validation snapshot, its record of what was checked, the package contains `mobilertc.aar`, sample apps and dynamic sample modules.